**Region first or token first? I never remember the argument order when creating a token-based Bedrock client in Anthropic's PHP SDK.**

The token comes first and the region second. Here is a full request to Claude Opus 4.6 on Amazon Bedrock:

```php
<?php

use Anthropic\Bedrock;

$client = Bedrock\Client::withApiKey('your-bearer-token', 'us-west-2');

$message = $client->messages->create(
    maxTokens: 1024,
    messages: [
        ['role' => 'user', 'content' => 'Hello!']
    ],
    model: 'us.anthropic.claude-opus-4-6-v1',
);
echo $message->content[0]->text;
```

The bearer token stands in for AWS credentials, and the reply text is at `$message->content[0]->text`. Models numbered 4.6 or lower don't support API version `2026-10-21` on Bedrock, and the latest SDK sends that version by default. Requests that send it can return a 400 error, so pin the last major SDK version before it.